Mei, a workplace technology manager at a hotel group, tried to refuse a connector and stop further requests for it in one go. The Claude API answered `503` with error code `block_not_recorded`, and she needs to know which half worked.

On the Deny Connector Request endpoint, `POST /v1/organizations/connector_requests/{directory_connector_id}/deny`, that code means the waiting members were denied but the Connector Request Block, which stops members from asking for the connector, was not recorded. Mei repeats the call to finish, keeping `block` set to `true`. The call is accepted as a retry while the request is `denied`, and it sets the block if none is set yet.

She again sends `anthropic-beta: ce-connectors-2026-09-16`. This beta Connectors API is available to Claude Enterprise organizations only, not to Claude Platform (Claude Console) organizations or those with HIPAA readiness enabled.